**`organization_id` in the Anthropic Terraform provider**

`organization_id` pins a provider block to one organization, and every block that targets the Claude API must set it. Cloud platforms use other arguments. The value appears on the Organization settings page of the Claude Console and in the output of `ant auth status`.

```hcl
provider "anthropic" {
  organization_id = "00000000-0000-0000-0000-000000000000"
}
```

Before any plan or apply, the provider verifies that its credentials belong to the pinned organization. On a mismatch it stops with an error that says "refusing to plan or apply".